**Anthropic's side of MCP Tunnels security**

*With MCP Tunnels, which parts of security does Anthropic own? Mainly I'm wondering what stops someone else from using our tunnel.*

Security for MCP Tunnels (private beta), which connects Claude to MCP servers in your private network, is shared between Anthropic and your organization. Anthropic is responsible for three things:

- Ensuring that only Anthropic can access tunnels.
- Validating your CA (certificate authority) certificate before connecting to your gateway, the MCP Gateway component you deploy.
- Ensuring that Claude only sends requests to tunnels owned by your organization.

The first item addresses your concern about outsiders. The model is shared, though, so duties such as protecting the tunnel token and TLS private keys and configuring OAuth on your MCP servers remain with you.